**My manager asked who our heaviest Claude Code users are in dollar terms. I've seen two APIs mentioned and can't tell which one answers that.**

Start with the cost endpoint of the Usage and Cost Analytics API (beta), which serves both Claude Console and Claude Enterprise organizations. Filter `GET /v1/organizations/analytics/cost` to the product and group by actor, the identity that made each request:

```
products[]=claude_code&group_by[]=actor
```

Include the `anthropic-beta: analytics-usage-cost-2026-08-24` header and an `anthropic-version` header if you call it directly. The other API you saw is probably the Claude Code Analytics API, an additional option for Claude Console organizations. It reports per-user Claude Code activity along with estimated cost, so it suits a Console team that also wants to see activity next to spend.